Most Compliance API 503s are worth retrying with backoff, but one delete failure never is. It can come from `DELETE /v1/compliance/apps/projects/{project_id}` on a project in the new projects experience or from `DELETE /v1/compliance/apps/chats/files/{claude_file_id}` on one of its files. The request deleted nothing, because the storage location of an organization's data could not be established, and the response always carries `x-should-retry: false`. The code in `error.details.error_code` is `organization_data_location_unknown`.